**From ID-JAG to access token without a redirect**

The user is not sent to the MCP Authorization Server's authorization endpoint when a Model Context Protocol (MCP) client follows the Enterprise-Managed Authorization extension, and the client must not make that redirect. The client already holds an Identity Assertion JWT Authorization Grant (ID-JAG) from the organization's identity provider. It presents this token to the MCP Authorization Server's token endpoint and receives an access token in return. The grant type for that request is `urn:ietf:params:oauth:grant-type:jwt-bearer`.